# Design note: retention in the Case bucket

Enterprise Frontier Safeguards (beta) stores four kinds of file in a customer's Case bucket: Safety Cases, in which Anthropic asks the team to investigate messages; Safety Notices, Anthropic's messages about cases; Transcripts, readable copies of the messages; and the team's responses. This note covers their lifetimes on Amazon S3.

## Two timescales

Files in `review-cases/`, `review-notices/` and `review-responses/` expire after 2,555 days by default, roughly 7 years. Files in `transcripts/flagged/` expire after up to 30 days. A case file can thus outlive the Transcripts it points to by years, and a team that wants to reread a message later must copy its Transcript to other storage before it expires.

## Extending the long timescale

One deployment setting lengthens retention of cases, notices and responses:

| Setup tool | Setting |
| --- | --- |
| CloudFormation | `ReviewExpiryDays` |
| Terraform | `review_expiry_days` |

The value is supplied when the setup file is deployed. It governs old versions too: once one of these files expires, is replaced or is deleted, it remains as a noncurrent version for up to the same number of days.

## Alternatives ruled out

Changing lifecycle rules by hand is not an option in either direction. Removing a required rule and adding an expiry rule each cause the bucket to fail **Test setup** or a later check.

Archiving by relocation is also excluded for Safety Case files. Anthropic rewrites each one at its original key, for example on closing, so the file must be neither moved nor edited. A cleanup job has to read `status.type` first and leave any case marked `open` undeleted, since Anthropic won't write a closed file when no valid one is found.